**`evaluated_permission` set to `ask` with async tools**

`ask` is the `evaluated_permission` value that marks a Claude Managed Agents tool call as needing the client's approval. In a session with async tools, the client allows or denies the call when the tool-use event arrives, whatever kind of tool it is. If it allowed a custom tool call, it starts the tool once the server echoes the confirmation. In Python, where `call` is the tool-use event:

```python
client.beta.sessions.events.send(
    session.id,
    events=[{"type": "user.tool_confirmation", "tool_use_id": call.id, "result": "allow"}],
)
```